**Blocking the `Write` tool from legacy code**

To stop the `Write` tool from changing files under the legacy folder, a `Write(path)` rule does nothing, because it is never consulted. According to the README of the Code Modernization plugin, matching for file writes goes through `Edit` rules instead. Anchoring a pattern at the root of the workspace takes a leading `/`. Both points come together in the deny rule the plugin recommends:

```json
"deny": ["Edit(/legacy/**)"]
```